**When an invalid MCP tool schema still reaches the Claude API**

Suppose an MCP tool's `$schema` names a JSON Schema dialect other than draft 2020-12, or Claude Code has feature flag fetching on and is still without its flags. Situations like these can put a tool with an unacceptable schema into a request, even though Claude Code filters out such tools while loading a server's tool list. Versions earlier than v2.1.328 could hit the problem with flag fetching off as well. The outcome is the invalid tool input schema error, a 400 response that points at `tools.N.custom.input_schema`.